Timing decides whether a Ruby program can change what a tool reported. Under the Claude SDK's tool runner (beta), the opportunity opens when `runner.next_message` returns and closes when the following request carries the results to Claude. Looking for a callback that delivers the results is fruitless, because the Ruby runner has none. It appends them to its own message array, so the code reads the final entry and mutates the blocks found there:

```ruby
tool_results_message = runner.params[:messages].last
tool_results_message[:content].each do |block|
  block[:cache_control] = {type: "ephemeral"} if block[:type] == :tool_result
end
```

Run this only after confirming that the entry is a `:user` message with array content. The array being edited is `runner.params[:messages]`.